# Worked example: listing the connections of a Locked down Claude Desktop on 3P fleet

A network engineer prepares firewall rules for Windows laptops that run Claude Desktop on third-party (3P) with the Locked down security profile, the example configuration for air-gapped or maximally restricted environments. Users have Code sessions available, and the offline installer has not been deployed.

**Step 1: the app's core traffic.** The engineer lists the organization's inference endpoint and its OTLP collector.

**Step 2: session start.** Without the offline installer, the app contacts `downloads.claude.ai` at session start for the VM bundle and the Claude CLI binary. Deploying the offline installer would take this host off the list.

**Step 3: Code sessions.** Two more destinations apply. The app reads pull request status from GitHub using the user's own `gh` sign-in, and it fetches from the repository's `origin`.

**Step 4: the virtual machine.** Claude's virtual machine checks for its own updates directly, even under this profile, so the engineer records that as separate traffic.

**Step 5: certificate checks.** On Windows, the app has the operating system ask DigiCert whether the certificates that signed the app are revoked. The engineer chooses to block these requests and configures the firewall to reject them immediately. The app then runs without the check.

**Step 6: shell commands.** The list so far does not bound what a Code session's shell commands can reach. On Windows those commands run unsandboxed, so any host that the network allows is reachable. Linux devices that lack Claude Code's sandbox dependencies behave the same way. To prevent this, the engineer can turn off Code on the affected devices.